**The shortest period, and how months are counted**

An operations director at a travel company wants Claude conversations gone after one week. Her fallback idea is "one quarter," and she is counting calendar days to work out what that means. She is the Primary Owner of the company's Claude Enterprise organization.

Custom data retention controls, available on the Enterprise plan to Primary Owners and Owners, set how long Claude stores chats and projects. One week is not possible, because the minimum retention period is 30 days.

Her calendar arithmetic is also unnecessary. Each month is counted as 30 days, whatever its calendar length, so a three-month retention period equals 90 days. For a chat, those 90 days run from the last message. For a project, they run from the last update. Data already outside the chosen period is permanently deleted as soon as she saves.